**Security requirements for MCP servers that expose tools**

Model Context Protocol (MCP) servers that expose tools, the named operations a language model can invoke to interact with external systems, have four mandatory security duties under specification version 2026-07-28. A server MUST validate all tool inputs, implement proper access controls, rate limit tool invocations, and sanitize tool outputs. All four carry the keyword MUST, while the security measures listed for MCP clients use SHOULD.